# Troubleshooting: Claude on Android Won't Do What I Asked

Several requests to Claude on Android run into known limits of its connection with device apps.

**"Claude won't create a reminder."**
Reminders are exclusively available on Claude for iOS. On Android, Claude can neither create nor manage them.

**"I asked 'What restaurants are near me?' and Claude can't use my location."**
Check your plan first. Members of Team or Enterprise plans can't access the location tool at this time. On other plans, Claude asks for location access if you haven't already granted it, then suggests nearby places and services based on where you are.

**"Claude can't look up my friend's number."**
Claude does not have direct access to your contacts. It can still draft the message for your default messaging app or for a third-party app such as WhatsApp, Slack or Messenger, and it can compose an email that opens pre-filled in your email app.

**"Health features aren't available."**
These features rely on Health Connect, Android's centralized platform for health and fitness data, and they are in beta. All of the following must be true:

- Your plan is Pro, Max or Ultra.
- Your device runs Android 14 or later.
- You have Health Connect.
- You are in the US, because access is currently limited to US users.

**"Claude sees my health data but won't log a workout or correct an entry."**
This is expected. Claude can read data from Health Connect, but it cannot write new entries there or modify existing ones. Claude is also not a medical device and cannot give medical guidance, so always consult a licensed professional.